A solo in-house lawyer at a manufacturer has no contract lifecycle management (CLM) system and doesn't use Slack. He assumes a contracts plugin won't be usable without them.

The commercial-legal plugin in Anthropic's claude-for-legal repository plans for missing tools. Its practice profile, written during the cold-start interview, lists four integrations with a status and a fallback for each:

- Without a CLM (Ironclad, Agiloft, etc.), record-keeping is manual and renewal-tracker runs against a local register.
- Without e-signature (DocuSign, etc.), the user routes for signature outside the plugin.
- Without document storage (Drive, SharePoint, Box), the user uploads agreements directly for each review.
- Without Slack, alerts and stakeholder summaries are delivered inline instead of posted.

In his case, renewals are tracked in a local register and alerts arrive inline. If he connects a tool later, `/commercial-legal:cold-start-interview --check-integrations` re-checks the status.